The Anthropic Trust Center, at trust.anthropic.com, provides security resources and information about Anthropic's security program. The resources there include the SOC 2 Type 2 report and the ISO 27001 certificate, among others. Claude Code is developed according to that security program, so the Trust Center is the place to learn more about the foundation it is built on.